**What Claude is shown and asked for when profiling a graph entity**

Two or three paragraphs of factual summary, three to five atomic and traceable key facts, and a time range make up a node profile in the Claude Cookbook's Python guide to knowledge graph construction. To produce them, `claude-sonnet-5-5` receives what the entity is called, what type it is, every excerpt that mentions it, and its known graph relations. All of this is laid out in one template, `SUMMARIZE_PROMPT`, whose placeholders are `{name}`, `{etype}`, `{excerpts}` and `{relations}`.

```python
SUMMARIZE_PROMPT = """Generate a knowledge-graph profile for this entity.
Entity: {name} ({etype})
Source excerpts mentioning this entity:
{excerpts}
Known relations in the graph:
{relations}
Write a 2-3 paragraph factual summary synthesized from the excerpts, resolving any contradictions by preferring the most specific claim. Include 3-5 atomic key facts, each traceable to the sources. For the time range, use YYYY or YYYY-MM format, or "unknown"/"ongoing" where appropriate. Do not invent facts not supported by the excerpts."""
```